# How MCP connections changed in Claude Agent SDK for TypeScript 0.3.326 and 0.3.327

An application built on the Claude Agent SDK for TypeScript lists its Model Context Protocol (MCP) servers in `mcpServers`, and the SDK hands that list to Claude Code. Two consecutive releases changed how the list is delivered and how connections behave afterward.

**Delivery.** Until 0.3.326 the list travelled on Claude Code's command line, a mode called `'argv'`. That release added `mcpServersDelivery: 'initialize'`, which puts the list in the initialize request and needs the bundled Claude Code or newer. It deprecated `'argv'`, then the default, and announced that a future release would default to `'initialize'`, leaving apps on an older Claude Code to update it or set `'argv'`. The default switched in 0.3.333.

**Recovery after a drop.** Version 0.3.327 lengthened background retries to about a day, where they had lasted at most about 27 minutes. The longer window covers most MCP servers that run on other machines and are reached by hostname over https.

**Request identifiers.** The JSON-RPC `id` on requests to an SDK MCP server moved from a number to a string in 0.3.326 and returned to a number in 0.3.327. The later release also reverted a fix from 0.3.326, which had addressed a tool result from an SDK MCP server being lost, or delivered to another call, after a reconnect.

**Administrator takeover.** An administrator's `managed-mcp.json` can arrive while a session is running, and the user's own MCP servers then stop loading. Version 0.3.326 added a `system/informational` warning tagged `managed_mcp_arrived` for this event, so a host can tell a policy change from a network drop.